# Troubleshooting: problems after trimming tokens in a Claude API agent

**Claude stopped calling an MCP server's tools.**
Check whether the MCP connector has `default_config: {defer_loading: true}`, which defers the server's toolset, and whether the request contains the tool search tool. Anthropic tried a deferred public GitHub toolset without tool search on an earlier Claude model, and the server's tools went uncalled in every run. Add the tool search tool. Deferral remains worthwhile: in tests on that model it cut run cost at equal accuracy.

**Claude searches before using everyday tools.**
Too many tools are marked `defer_loading`. Leave the 3 to 5 most used tools loaded so that Claude can call them immediately.

**Cost went up after enabling context editing.**
Context editing clears stale tool results, and each clear is paid for with a cache write. Frequent small clears multiply those writes. Switch to a few large batches.

**A trimming change removed tokens but the bill did not fall.**
Trimming levers interact with the prompt cache and with each other, and not all of them saved money in Anthropic's measurements. Compare net cost before and after the change. Cache diagnostics confirms whether the cached prefix survived and shows where it diverged.

**Requests fail, or output tokens rise, after stripping thinking blocks.**
On models with preserved thinking, such as Claude Haiku 5.5, Claude Sonnet 5.5, Claude Opus 5.5 and Claude Fable 5.2, dropping thinking blocks from assistant turns can cause either symptom. Return each assistant turn exactly as it arrived.

**A request still fails after compaction.**
On those same models, turns kept after a compaction's summary are a special case. Their own rules decide when to send thinking back and when to remove it, so look up the rules for compaction with preserved thinking for these turns.